An internal wiki assistant displays only the first text block of each Claude response. After its developer turns on source references for the wiki pages, answers seem to stop partway through.

The display code is assuming a single block. With citations enabled on the Claude API, through `citations.enabled=true` on each document, a response might include multiple text blocks. Each text block can contain a claim that Claude makes and a list of citations supporting that claim. The fix is to loop over all the text blocks in order, render each one's text, and attach a footnote or link wherever a block has citations. This layout also tells the interface which evidence belongs to which statement, since the citations sit on the same block as the claim they support.